**Confirming the npm release before moving on to the MCP Registry**

To be sure that an npm publish succeeded, the publisher of a package-based Model Context Protocol (MCP) server can open the package's page in a browser. This check sits between publishing to npm and publishing the server's metadata to the MCP Registry (in preview). For a package named `@my-username/mcp-weather-server`, the address to visit is its npm URL, https://www.npmjs.com/package/@my-username/mcp-weather-server.